**Sort order of `GET /v1/compliance/apps/chats`**

The List chats compliance endpoint of the Claude API, `GET /v1/compliance/apps/chats`, sorts its results chronologically in ascending time, so earlier timestamps come first. The timestamp used for sorting is the one named by the `order_by` query parameter, which defaults to `created_at`. When two chats have the same value for that key, the chat id breaks the tie.